**What does the tag "cached, not verified" mean in a latency report?**

*It appeared next to a prompt caching limit in the write-up for our Claude API app.*

It marks a fact taken from a stored reference copy because the live documentation page couldn't be fetched. The value hasn't been confirmed against the current page.

The normal rule in Claude API latency work is to fetch a feature's live page before stating its availability, a parameter, a limit or a price, and to fetch the live pricing page before giving any dollar figure. When a fetch fails, the report says so, and it falls back on a stored copy only where one exists for that feature, with this label attached.